An administrator at a logistics firm wanted the shortest possible label for the company's plugin catalog and chose `Org`. He plans to distribute it to staff who use Claude Desktop, and validation objects to the name.

Claude Desktop's managed marketplace sync rejects three marketplace names: `org`, `org-provisioned`, and `unknown`. The rejection applies in any casing, so `Org` and `ORG` fail just as `org` does. Claude Code's validator flags this ahead of time. Running `claude plugin validate .` from the marketplace directory prints:

```text
Marketplace name "<name>" is reserved in Claude Desktop
```

It is classed as a warning, but the sync will still refuse the name. The fix is to rename the marketplace to something outside that list, such as `logistics-plugins`. Changing only the capitalization won't help.